`tunnel-client` is the part of the Claude Enterprise MCP tunnel stack that dials out to Anthropic. It authenticates with a connect token and stays connected, so that Claude's requests for your private Model Context Protocol (MCP) servers can arrive over that link. The stack runs inside your own network, and that network has to permit outbound connections to Anthropic. An HTTP forward proxy can carry those connections, so the stack also works where outgoing traffic is relayed through one.